Continuous defense calls for long workflows, and Anthropic says it offers a model able to sustain them while also reading code with care and understanding real risks. Organizations can also get cyber defense powered by this model through Anthropic's partners, according to the company's cybersecurity solutions page. The model in question is Claude Opus, which the page names without giving a version number in this description.